A backend developer at a logistics startup has several AI coding conversations going in her command line and keeps wishing there were a single screen where she could see all of them and work with any one. Anthropic introduced that screen on May 11, 2026, under the name agent view. It is part of Claude Code and serves as one place to manage every Claude Code session a user has. Agent view works in the CLI, where its purpose is to improve how sessions are visualized and how a user interacts with them. For the developer, this means her sessions are gathered in one list in the terminal. She can bring it up by running `claude agents`.